An Enterprise Admin API key that has the `read:academy` scope is the first prerequisite for the Claude Academy enrollments endpoint, which lists members' records in Anthropic's courses. The organization's primary owner creates it in claude.ai. The second prerequisite applies if you use an SDK or the `ant` CLI: it has to be the latest version. Put the key in a secrets manager, since whoever holds it can read members' email addresses and course records. Only Claude Enterprise organizations without HIPAA readiness enabled can use the endpoint.